**When an idle SSH or WSL session outlives its retention period**

Pending activity postpones the removal of a remote Code session in Claude Desktop on third-party (3P), but doesn't prevent it. An SSH session waits if it has an unsent message, or a background command or scheduled task known to the app. A session also waits when its Claude Code process is out of the app's reach, which happens with a disconnected host and with WSL. The usual limit is 37 idle days past the `codeSessionRetentionDays` period, after which deletion goes ahead regardless. These rules belong to the `codeSessionRetentionIncludeSshAndWsl` key, supported from version 18.19841.0.